An Unclear lead, in the speed-to-lead skill of Anthropic's Small Business plugin, gets exactly one question from Claude: the one that resolves which bucket the lead should be sorted into. The skill warns that a four-question form at this point loses the lead. Its made-up example reply:

```
Hi Sam,

Happy to help with this — one thing I need first: is this for a commercial
building or a house? Changes who I'd send and what it runs.

Thanks, Ray
```